CiteLLM, a connector in the Claude marketplace that adds citations to answers about PDFs, has users sign in with Google. On data handling, CiteLLM makes two statements about the PDFs a user uploads: they are private and temporary by default, and they are never used for training. Both statements are CiteLLM's own, made in its listing on claude.com.